**Q: I installed the Claude for Healthcare plugin and noticed a skill called fhir-developer. What is it for, and can I treat it as ready for clinical work?**

The `fhir-developer-skill`, at `plugins/healthcare/skills/fhir-developer/SKILL.md` in Anthropic's GitHub repository anthropics/healthcare, is a FHIR API development guide for building healthcare endpoints. It is meant for four kinds of work:

- creating FHIR REST endpoints for Patient, Observation, Encounter, Condition and MedicationRequest
- validating resources and returning proper HTTP status codes and error responses
- implementing SMART on FHIR authorization and OAuth scopes
- working with Bundles, transactions, batch operations or search pagination

It is not ready for clinical use. The Claude for Healthcare plugin that contains it is experimental and provided as-is for evaluation against test or sandbox systems. The plugin is not validated for clinical use and is not a medical device.